**Q: We run our company logins through Okta. My understanding is that the July 2026 MCP spec lets servers hook into it without hacks. Is that right?**

Yes, that matches what Anthropic's Claude changelog said on July 28, 2026 about the fifth spec release of the Model Context Protocol (MCP). The release hardened authorization by aligning it with production OAuth 2.0 and OIDC deployments. According to the changelog, this means MCP servers connect to enterprise identity systems without workarounds. It names Okta and Entra as examples of such systems, so your setup is one of the two it mentions directly.